**Archiving a federation issuer from TypeScript**

Federation issuers are archived with a POST to the issuer's `/archive` sub-path, which answers with a `FederationIssuer`; no delete operation is listed for them in Anthropic's TypeScript SDK. Issuers can also be created (POST), read by ID (GET), updated (POST) and listed (GET, typed `FederationIssuersPageCursor`) under /v1/organizations/federation_issuers. Those operations are `archive`, `create`, `retrieve`, `update` and `list` on `client.organization.federation.issuers`.

```ts
// POST /v1/organizations/federation_issuers/{federation_issuer_id}/archive
client.organization.federation.issuers.archive(federationIssuerID)
```